A cloud engineer provisions his company's Claude access from Java. His code creates federation rules that each point at a service account, and he has written a helper to cut down the repeated setup. He also manages Google Cloud projects from the same codebase.

Version 3.14.0 of the Anthropic Java SDK (2026-11-24) addressed the repetition by adding a shorthand for a federation rule's service account target. After upgrading to 3.14.0 or later, he can use that shorthand where his helper now sets the target.

The release had three other additions. It added Google-managed data controls for Google Cloud projects, and separately Google-managed data controls for user profiles. It also added support for compliance review cases, notices and items. Java code that calls any of these through the SDK needs 3.14.0 as its minimum version.